Bidders on a live-auction site get instant item descriptions from Claude. The requests include `speed: "fast"` for fast mode and a `fallbacks` setting that lets another model take over a refusal. A developer is now writing a manual retry and has to decide which of the two fields to carry over.

Each has its own condition. `fallbacks` comes out when the retry sends a credit token, the token that redeems fallback credit from the refusal. `speed: "fast"` comes out unless the site has fast mode on the fallback model.

A retry that sends a token to a model without fast mode therefore loses both fields. The developer shouldn't use the occasion to tidy other parts of the request: a retry that redeems a credit may change only what Claude Platform's rules on fields that must match allow.